**Q: I set up programmatic tool calling on the Claude API and expected a finished answer, because I figured the container runs my tool for me. Instead the response ended at `stop_reason: "tool_use"`. Did something break?**

Nothing broke. The script Claude wrote is paused and waiting for you. When code in the code execution container calls one of your tools, execution stops and the API responds with `stop_reason: "tool_use"`, a `container` ID, and a `tool_use` block for that tool. The block's `caller` field identifies the code execution run that made the call. Your application has to provide the tool result. Once you return it, the code resumes and can run to completion. This flow applies with code execution tool version `code_execution_20260120` or later.